A birdwatching journal written in Python feeds field records to Claude from a tool server that the app connects to itself. Nearly every record converts cleanly. A few raise `UnsupportedMCPValueError`, and several of those turn out to be pointers to other records instead of the records themselves.

The app uses the Anthropic SDK's client-side MCP helpers, functions such as `mcp_message` and `mcp_resource_to_content` that convert Model Context Protocol (MCP) types into Claude API types. Conversion fails when the Claude API doesn't support an MCP value. This can happen with an unsupported content type, an unsupported MIME type, or a resource link. The pointers are resource links, and they have a direct fix: resolve each link with the MCP client first, then hand the resolved content to the conversion function. For the remaining failures, inspect the content type and MIME type of the value.